With $200 to outfit a first apartment kitchen, a student asks an assistant whether a pan at $70, a knife set at $85 and a kettle at $60 all fit his budget. Each item looks affordable alone.

The shopping agent's `search-discovery` skill in Anthropic's `anthropics/commerce-agents` repository requires arithmetic before reassurance. Before saying that several options fit under a figure, the agent is told to add up their prices. Here the sum is $215, which is over $200, so the agent gives that sum to the student. The skill adds a second rule for the same case: the agent offers no chip, meaning no suggested option, for a bundle that the sum rules out. The three-item set would therefore not be offered to him as a bundle.